**Remote Control vanished from Claude Code after an update. The only unusual thing about my setup is that `ANTHROPIC_BASE_URL` points at my company's own host. I thought only Bedrock, Vertex and Foundry setups lost it?**

That used to describe the restriction, but Claude Code 2.1.196 extended it on June 29, 2026. That release disabled Remote Control when `ANTHROPIC_BASE_URL` points at a non-Anthropic host, which covers your setup.

The change matched behavior that already existed under three other variables:

```
CLAUDE_CODE_USE_BEDROCK
CLAUDE_CODE_USE_VERTEX
CLAUDE_CODE_USE_FOUNDRY
```

What you are seeing is therefore deliberate and not a broken install. When Remote Control is missing, check those three variables and also check which host `ANTHROPIC_BASE_URL` points at.